Curative, a health insurer, had signed 23,000 provider contracts with Gwen, its deal-making agent built on Claude, as of Anthropic's November 10, 2026 article about the company. New contracts were arriving at 2,000 to 2,400 a week, compared with 2,100 across the whole of 2025. CEO Fred Turner explained why the old pace fell short: "at 2,000 a year, we realized it would still be a 30-year build." The article adds that hiring alone couldn't close a gap that size.